The `input_required` response in the ephemeral tool workflow of Model Context Protocol (MCP) proposal SEP-2322, Multi Round-Trip Requests (created 2026-02-03), tells the client that a tool call is incomplete. It is normally sent as a single response, not on an SSE stream. For now, a server may also legally send it on an SSE stream, for example after progress notifications, though a future SEP may change that. On a stream it must be the last message, just as a normal response would be.